Ravi builds a refactoring agent in Python with the Claude Agent SDK. It already keeps backups of the files it edits, and he has just added an adapter so transcripts go to S3 and other hosts can resume them. Now the SDK throws as soon as a query starts.

The cause is the pairing of file checkpointing with a session store. File checkpointing is enabled with `enable_file_checkpointing` in Python and `enableFileCheckpointing` in TypeScript. A session store is the `SessionStore` adapter given as `session_store` in Python or `sessionStore` in TypeScript. Checkpointing saves its file backups directly on local disk, and the SDK does not mirror those backups to the store, so both SDKs throw at startup when the two are set together. Ravi has to choose for each run: keep the store and drop `enable_file_checkpointing`, or keep checkpointing and run without `session_store`.